Claude Haiku 5.5 became the replacement for Claude Haiku 4.5 on October 29, 2026. The swap took place in the model selector, the menu for choosing which model responds, in chat, Claude Cowork, and Claude Design. It applied to the Free, Pro, and Max plans, including the Claude Desktop and Claude Mobile apps.